Creating a project from the Decisions folder is the recommended step for teams that log decisions regularly with Claude Cowork. The Decisions folder is the working folder where Claude appends entries about what was decided, who owns the next steps, and what remains open. Building a project from that folder keeps the log format attached to the work.